The roll-forward skill, found in the month-end-closer plugin of Anthropic's anthropics/financial-services repository, is intended for month-end close packages and audit support. It works from three inputs: an account (or an account group), an entity and a period. Given those, it has Claude produce a roll-forward, meaning a schedule that ties the account's beginning balance to its ending balance for that period.